**Giving an agent the tools from your own server**

For months, a ski-resort app has copied lift-status data into prompts by hand, even though the resort already runs a server that offers those lookups as tools. The developer wants Claude to call them itself.

Claude Managed Agents (beta) supports this through an MCP server, an external tool server reached at a URL. In the TypeScript SDK, the connection takes two matching entries in `client.beta.agents.create`. The first, in `mcp_servers`, gives the server a name and a URL. The second, an `mcp_toolset` entry in `tools`, refers to that same name through `mcp_server_name`.

```typescript
const agent = await client.beta.agents.create({
  name: "MCP Agent",
  model: "claude-opus-5-6",
  mcp_servers: [
    { type: "url", name: "my-tools", url: "https://my-mcp-server.example.com/sse" },
  ],
  tools: [{ type: "mcp_toolset", mcp_server_name: "my-tools" }],
});
```

The `mcp_servers` entry carries no auth. Credentials go in a vault, which a session attaches with `vault_ids: [vault.id]` in `client.beta.sessions.create`.